A press was still down when the day closed, and one breakdown write-up never said whether safety was involved. The reliability engineer can't find either in the day's total of lost minutes and asks where they went.

The pulse day record in the claude-for-manufacturing plugin, the daily history row for each site, counts them separately in two required integers. `open_outages` counts outages still open at the day's end. Their minutes are null, not 0, and they sit outside the downtime total, `downtime_minutes_total`. `blocked_safety_unknown` counts diagnosis records held out because `safety_flagged` is missing. Those records stay outside every ranking, total and price.

A day with neither case reads:

```yaml
open_outages: 0
blocked_safety_unknown: 0
```

On the engineer's day, the press appears in the first count and the write-up in the second.